**Extra text blocks inside `search_result.content`**

The `content` field of a `search_result` block in the Claude API is an array of text blocks, and it can hold supporting text as well as the retrieved passage. This matters for custom tools, because a `tool_result` with search results cannot contain a standalone `text` block. Supporting text placed inside a result's `content` array is accepted, and Claude can cite it like the rest of that result.

```json
{
  "type": "search_result",
  "source": "https://docs.company.com/pricing",
  "title": "Pricing Plans",
  "content": [
    { "type": "text", "text": "The Enterprise plan has custom pricing." },
    { "type": "text", "text": "Note: quotes are issued by the sales team." }
  ],
  "citations": { "enabled": true }
}
```